**Q: I've got the old contract in one place and the vendor's new proposal in another. How should I organize files so Claude Cowork can prep the renewal, and where does its output end up?**

Gather four things into one working folder: the current agreement, the renewal proposal, your usage export and the comparable quotes. For example:

```
Procurement / Northwind-renewal-2026
  Northwind-MSA-2024-signed.pdf
  Northwind-renewal-proposal-2026.pdf
  usage-and-comparables.xlsx
```

Set that folder as the working folder, and it shows in Cowork's chat bar. Claude Cowork diffs the two contracts there. It then writes the redline table (the material changes between the two versions) and the negotiation brief back into the same folder, next to the contracts.